**Which ERP record types does Claude for Manufacturing actually read, and what for?**

The plugin's ERP-scope reference lists them in six groups. `item` and `assemblyitem` are used by every skill for the part master and for standard and average cost. `salesorder` and `itemfulfillment` supply demand, late orders and shipments for containment. `purchaseorder`, `itemreceipt` and `vendor` give supplier history plus heat and lot receipts. `inventorynumber` provides the lots on receipts and fulfilments. `workorder` covers production work orders and closed-job actuals. `location` shows where stock sits and which locations belong to this plant. During onboarding, Claude for Manufacturing checks these types and records each as present or absent, with its custom fields.